**Briefing: The Background Remover Plugin in the Claude Marketplace**

Background Remover is a plugin listed in the Claude marketplace, at claude.com/marketplace/plugins/background-remover. Its listing describes a single job: the plugin takes a photo or image from the user's MegaScenes library, cuts out the subject, and delivers that subject on a transparent PNG. A transparent PNG is an image file in PNG format whose background is see-through, so the subject stands alone.

**Intended uses.** The listing names four kinds of work that the result is meant for:

- product shots
- stickers
- profile pictures
- designs

**Contents.** Under the heading "What's included," the listing shows two components.

1. *Megascenes Background Remover* is the component that connects to megascenes.com.
2. *background-remover*, written in lowercase with a hyphen, is the component whose description states when it should be used.

**When the second component applies.** The description of background-remover begins, "Use whenever the person asks for the background of a photo or image to be removed, a cutout, or a transparent PNG of a subject." The three requests it covers are therefore a background removal, a cutout, and a transparent PNG of a subject. According to the same description, the component delivers the result as a finished file with Background Remover by MegaScenes.

**Adding it.** The listing page carries an "Add to Claude" link, which opens in a new tab.